MVB Bank is a small financial services company in North America, founded in 1999. It runs two lines of business. For fintech companies nationwide, it powers solutions in payments, card issuance, sponsorship lending and online gaming programs. In its established markets, it provides traditional retail and commercial banking services. Anthropic profiles MVB Bank in a customer case study about the bank's use of Claude.